**Session tool runner for Managed Agents: which platforms?**

Two: the Claude API and Claude Platform on AWS. On both, tool runner support for Managed Agents is in beta and applies to all models. The session tool runner is the helper in the Python, TypeScript and Go SDKs that runs your tools for a Managed Agents session's custom tool calls, while the session runs the agent loop.

The other platforms have tool runner support for the Messages API alone. Those are Amazon Bedrock, Amazon Bedrock (bedrock-runtime), Claude Models on Google Cloud (Anthropic managed and Google managed) and Microsoft Foundry, and the status there is beta as well.